**Marking a gateway model for the 1M-token context window**

To tell Claude Desktop on third-party (3P) that a model behind your LLM gateway supports the 1M-token context window, the field to use depends on where the model list comes from. For a model that you list in `inferenceModels`, the entry's field is `supports1m`. For a model that the app discovers, the gateway marks it in the `/v1/models` response in one of two ways: by reporting a `max_input_tokens` of at least 1,000,000, or by including `supports_1m: true`.